Beta header is the Claude Platform term for a value that opens access to experimental features and new model capabilities ahead of their inclusion in the standard API. Outcomes in Claude Managed Agents, where an agent revises its work until a rubric is satisfied, require `managed-agents-2026-04-01`. Filtering files by `scope_id` to find a session's deliverables needs the same header, passed explicitly in this Python SDK call:

```python
files = client.beta.files.list(scope_id=session.id, betas=["managed-agents-2026-04-01"])
```